When a sales team's documents live in Notion, Google Drive, Atlassian (Confluence) or Microsoft 365 (SharePoint), Anthropic's sales plugin has an included server for them, with the condition that Microsoft 365 be set up at the organization level. Teams using Guru, Box or Dropbox find those listed as other options. The category covering all seven is called "Docs and knowledge base", with the placeholder `~~knowledge base`.